**The `session.status_idled` webhook pattern**

In Claude Managed Agents, the `session.status_idled` webhook pattern supports human-in-the-loop workflows without long-lived connections. The Claude Cookbook covers it in "Managed Agents tutorial: production setup" (April 2026), an end-to-end production guide by Paul Yang. The same tutorial includes vault-backed MCP credentials, the `session.budget_reached` webhook, `inference_geo` pinning for data residency, and the CRUD (create, read, update, delete) verbs of the resource lifecycle.